**Someone on my team says all the `...Of...` event constructors for Managed Agents were deleted in Go SDK v2, including tool confirmation. Should I rewrite those calls as union literals?**

That overstates it. In Anthropic's Go SDK v2 (Claude API version 2026-10-21), these beta event constructors remain:

- `BetaManagedAgentsEventParamsOfUserToolConfirmation`
- `BetaManagedAgentsEventParamsOfUserDefineOutcome`
- `BetaManagedAgentsDeploymentInitialEventParamsOfUserDefineOutcome`

Their signatures are shorter: the `type_` argument is gone, because the required one-value `Type` field is now a constant. Delete that argument from each call and the rest can stay. The constructors that were actually removed are those with no argument besides `type_`, such as `BetaManagedAgentsEventParamsOfUserInterrupt`.